**Q: Which part of a Claude skill's SKILL.md deserves the most care, and what does a good version look like?**

Anthropic's guide to creating Skills calls the description field the most critical component, because it determines when the skill (custom instructions for a task or domain) activates. Write it from Claude's perspective and balance four elements: specific capabilities, clear triggers, relevant context and boundaries.

The guide's weak example is "This skill helps with PDFs and documents." Its strong PDF example gives Claude more data points: specific verbs (extract, create, merge), concrete use cases (form filling, batch operations), and a statement of what the skill is not for, which reads "Not for simple PDF viewing or basic conversions."